**The diagnosis header and model downgrades**

The diagnosis header belongs to the prefix check, the test for an edited history, so it is absent when Claude Fable 5.1's `thinking` blocks are replayed to Claude Opus 5 or Claude Fable 5. As of 2026-09-03 such a downgrade also produces no 400, in either `"error"` or `"drop_block"` mode of `prefix_mismatch_behavior`. The Claude API does report the omitted blocks when the preserved-thinking beta header is on, one entry for each:

```
{"type": "thinking_dropped", "reason": "model_binding_mismatch", "path": ...}
```